**`Esc` and `Ctrl+C` during computer use**

`Esc` is the key that stops Claude while it is using your computer from the Claude Code CLI on macOS. Press it in the terminal at any time. When Claude has full control, meaning it has taken over your screen, `Esc` also works from inside an app you approved. `Ctrl+C`, pressed in the terminal, is the fallback for cases where Claude keeps working. Computer use, which lets Claude click and type in apps, is available on Pro, Max, and Ultra plans and in public beta on Team and Enterprise.